Checking a Reddit user's karma and post history, pulling up a post in full along with its comments, and making sense of Reddit's culture and terminology are three tasks that a Claude Desktop user can hand to one plugin. All three appear as key features on the Claude marketplace page for Reddit MCP Buddy.